**Decision guide: one file, a known set, or the whole list in the Claude Files API**

The right way to inspect files stored with the Claude Files API depends on how much you already know about them. A file ID is the identifier returned at upload.

| You have | Use | Notes |
| --- | --- | --- |
| One ID and want its details | `client.files.retrieve_metadata(file_id)` | It returns information about that file. |
| Several IDs, 100 or fewer | The list endpoint with `ids[]` query parameters | One request replaces paging. |
| No IDs | `client.files.list()` | It lists your uploaded files. |
| An ID you no longer need | `client.files.delete(file_id)` | It deletes the file from your workspace. |

The `client.files` calls in the table come from the Python SDK.

**Browsing suits recent activity.** Results arrive newest first, so the default page of 20 files shows the latest uploads. Raise `limit` when a larger page is useful, up to the maximum of 1,000.

**An `ids[]` lookup follows its own rules.** It is a separate mode of the list endpoint, and it cannot be mixed with `page` or `limit`. Its response is a single page every time, and `next_page`, the cursor that would otherwise lead to further results, is `null`. A set larger than 100 IDs has to be split across several requests.

**Absence is not reported as an error.** When one of the supplied IDs matches no file in your workspace, the API drops it from the `data` field and answers normally. Code that needs to know which files are gone must compare the returned IDs with the requested ones.

**Deletion is final.** A deleted file cannot be recovered.